The **Commenter** role in Claude Code artifacts lets people in your organization leave comments on a page. An artifact is a live, interactive web page that Claude Code publishes from your session to a URL on claude.ai. You assign the role from the artifact's share dialog, which opens from the **Share** control in the page header. Claude can read the comments that come in and reply to them, and that capability needs Claude Code v2.1.221 or later.